An auction house connected its lot-cataloging assistant to Claude during an early trial and never touched the install afterward. Something has now broken, and the developer wants to know whether the current repair steps are safe to follow.

The first check is whether this Claude Enterprise MCP tunnel is a research preview tunnel. Its page in claude.ai gives it away through any one of three signs: a **Beta** badge, a **Beta token**, or the absence of a **Connect tokens** section.

If one of them is present, the release decides. On release 3.0.0 or later, the setup repairs apply to the tunnel. On anything earlier they don't, and the auction house has two routes: follow the procedure for upgrading from research preview, or contact its Anthropic account team.